**Q: Adding diagnostics to a PHP worker that streams a Claude Managed Agents session. Which properties hold the tool name and the error text, and can I just read `$event->error->message`?**

For tools, watch for `agent.tool_use` events; the name of the tool is in `$event->name`. For failures, watch for `session.error` events, and read the message with PHP's null-safe operator plus a fallback rather than a plain property chain: `$event->error?->message ?? 'unknown'`. Inside a `foreach ($stream as $event)` loop over the session stream from the PHP SDK, both cases fit in one `match`:

```php
match ($event->type) {
    'agent.tool_use' => print("\n[Using tool: {$event->name}]\n"),
    'session.error' => printf("\n[Error: %s]", $event->error?->message ?? 'unknown'),
    default => null,
};
```

If the error or its message is null, the line prints `unknown`.